Sometimes the latest exchanges should survive word for word when a Claude message thread restarts from a summary under the threshold compaction beta (`compact-2026-01-12`). Copy those turns into the create request and finish on a `user` message, stripping `thinking` and `redacted_thinking` blocks from them if the model has preserved thinking. Their position is after the opening `assistant` message, the one carrying the `compaction` block.